**Besides the token, which IDs does `WorkloadIdentityCredentials` in the Anthropic Python SDK take? I'm wiring up an EKS worker.**

Four, alongside `identity_token_provider`: `federation_rule_id`, `organization_id`, `service_account_id` and `workspace_id`. On EKS they can come from environment variables in the Pod spec. The first three are read with `os.environ[...]`, while the workspace uses `os.environ.get(...)`; `ANTHROPIC_WORKSPACE_ID` is required when the federation rule covers multiple workspaces. Once the client exists, calling the Claude API is unchanged:

```python
import os

import anthropic
from anthropic import IdentityTokenFile, WorkloadIdentityCredentials

credentials = WorkloadIdentityCredentials(
    identity_token_provider=IdentityTokenFile(os.environ["ANTHROPIC_IDENTITY_TOKEN_FILE"]),
    federation_rule_id=os.environ["ANTHROPIC_FEDERATION_RULE_ID"],
    organization_id=os.environ["ANTHROPIC_ORGANIZATION_ID"],
    service_account_id=os.environ["ANTHROPIC_SERVICE_ACCOUNT_ID"],
    workspace_id=os.environ.get("ANTHROPIC_WORKSPACE_ID"),
)
client = anthropic.Anthropic(credentials=credentials)

message = client.messages.create(
    model="claude-opus-5-6",
    max_tokens=1024,
    messages=[{"role": "user", "content": "Status check from the worker"}],
)
```